The 4D framework is the structure that Claude Academy uses to teach AI Fluency. It has four parts, each beginning with the letter D: Delegation, Description, Discernment, and Diligence. Learners meet the framework in the course "AI Fluency: Framework and foundations", where it serves as the means of learning to collaborate with AI effectively, efficiently, ethically, and safely.